Priya copied a colleague's listing file for a Node.js server and edited the names to describe her Python server. Everything looks right except one line she doesn't understand, which still says `npm`, and she wonders whether it matters.

It does. In the `server.json` file that describes a server to the MCP Registry (in preview), each entry in the `packages` array has a `registryType` field naming the kind of package. The values are `"npm"` for npm, `"pypi"` for PyPI, `"nuget"` for NuGet and `"cargo"` for Cargo (Rust) packages. Priya's server ships on PyPI, so her entry needs this:

```json
{
  "registryType": "pypi",
  "identifier": "database-query-mcp",
  "version": "1.0.0",
  "transport": {
    "type": "stdio"
  }
}
```

Had she written it in C# for NuGet, the value would be `"nuget"`; a Rust crate would use `"cargo"`.